**Reading the tool list of the Better Stack plugin for Claude**

The Claude plugin marketplace carries a Better Stack plugin whose listing gives the address mcp.betterstack.com. The plugin's stated purpose is observability for AI agents, and the listing spells that out as logs, metrics, dashboards, uptime and incidents. Below the description is a list of tools, the named actions that Claude can use through the plugin, and the names show which objects the plugin deals with.

Dashboards and charts account for nine of the listed names. Five concern the dashboards and charts themselves: `create_dashboard`, `add_dashboard_section`, `add_chart_to_dashboard`, `chart` and `chart_building_help`. The other four concern chart alerts: `chart_alert`, `chart_alerts`, `chart_alert_help` and `create_chart_alert`. Two names in this family end in `_help`, one about building charts and one about chart alerts.

A second family refers to objects that the five-part description does not name. Applications appear in three tools, `application`, `applications` and `create_application`. Clusters appear in `clusters`, cloud connections in `create_cloud_connection`, and team roles in `change_team_member_role`.

One naming pattern recurs across the two families. Chart alerts and applications each have a singular name, a plural name and a name that starts with `create_`: `chart_alert`, `chart_alerts` and `create_chart_alert` in the first case, and `application`, `applications` and `create_application` in the second. Dashboards are named differently, with one `create_` tool and two `add_` tools.